**Does the TRES Finance balance validator just add up a token across every network and compare the totals with DeBank?**

Not as its first choice. In the TRES Finance plugin for Claude Code, the `tres-asset-balance-validation` skill requires matching of regular assets to be chain-aware. DeBank's `all_token_list` endpoint returns a `chain` field for each token, with values such as `"eth"`, `"arb"` and `"bsc"`. On the TRES side, balances are tied to a specific platform through the wallet's `platforms` array or the balance's context. With both pieces available, the skill always prefers a per-chain match. Cross-chain aggregation exists only as a fallback after that.